**Batch Bundle (FHIR)**

A batch Bundle is a FHIR Bundle in which each entry is processed independently of the others. Partial success is allowed, so some entries can go through while others fail. The bundle reference of the `fhir-developer` skill, part of Anthropic's Claude for Healthcare plugin, lists independent operations as its use case and notes that the response reports a status for every entry.

```json
{
  "resourceType": "Bundle",
  "type": "batch"
}
```